**Does the Windows page file matter for Claude Desktop on 3P?**

Yes. Claude Desktop on third-party (3P) starts a virtual machine on the device for tasks, and on Windows you should make sure at least 4 GB is free at that moment, counting memory and the page file together. The readiness check, a small standalone program that confirms whether a device can run Claude's virtual machine, gives a warning when the free amount is lower. There are two ways to make more room: close other apps, or make the page file larger.